A payroll run entered at 11pm, with nobody having looked at the bank balance, is the outcome Anthropic's Small Business plugin attributes to treating cash checking and payroll entry as separate sessions. On this view, an owner asking "can I make payroll" and an owner asking to "run payroll" share one concern. That reasoning explains why the plugin's plan-payroll skill covers the cash question and the preparation of the run in a single chain.